Two restrictions went in at a concert-promotion company after its upgrade: the venue-scouting environment got its own list of hosts, and one role's permitted actions were narrowed. The team now plans to roll self-hosted Claude Managed Agents back to 0.18.0 and assumes that both restrictions will keep working.

Neither will be enforced by the old release. Releases 0.18.0 and earlier ignore an environment's own list of hosts, and they ignore any changes to what a role may do.

The fix lies outside the deployment's configuration files: those limits have to be enforced in the company's firewall or identity provider. The team writes down the hosts on the environment's list and the changes made to the role, then reproduces them there as part of the rollback.